Release engineer Oskar wrote a small shell script that sends follow-up instructions to a long-running Claude task every evening. One night the log holds an unfamiliar line, and he wants to know how to read it.

His script calls Claude Code with the `--cloud <session-id>` flag, which targets an existing cloud session:

```bash
claude -p "your message" --cloud <session-id>
```

When `claude` runs with `--cloud <session-id>`, with or without `-p`, the CLI puts `Error: ` in front of its errors. If a delivery fails, it is wrapped as `failed to send message to cloud session <id>: <reason>`. Oskar now knows that `<id>` identifies the session and that the `<reason>` part at the end is what tells him what went wrong, so he searches his log for `Error: ` and reads from there.